To have Claude hear you only while a button is held down, with release sending your words, select push-to-talk in the voice mode settings of the iOS or Android app. To have Claude listen continuously so that you can talk at any moment, select hands-free instead. These are the two listening modes for Claude's spoken conversations. Muting the mic is also available in voice mode for any moment when Claude should not be listening.